Two copies of the same shopping list UI can sit in one Claude conversation, and when Claude calls a tool to add milk, only one of the two receives that call. A developer building an MCP App therefore shouldn't write a tool that expects to run in both copies. The design rule is to limit each tool's effect to its own copy's state. Each copy is called a view, and the tools that Claude calls inside it are app tools, which are available only in some organizations and conversations.